A missing memory download option in Claude has several possible causes: memory is turned off, data export is blocked, or, on a Team or Enterprise plan, the person is an owner or the organization doesn't have "Allow members to export their own data" on. Where none of those conditions apply, memory can be saved as a .zip containing Markdown files. The control is the "Export" option beside Export memory, located in Settings > Your Claude on Claude Desktop or the web.